Claude Opus 4.8 needs the scope of an instruction stated explicitly when you want that instruction applied broadly. The model interprets prompts literally and does not silently carry a rule from one item to another, so the prompt should say how far the rule reaches. A formatting instruction with its scope stated looks like this:

```text
Apply this formatting to every section, not just the first one
```